A workspace is the unit that Claude Platform provides for organizing API usage inside an organization. You can use one for each project, each environment or each team. Every additional workspace you create can be assigned four kinds of things: members, service accounts, Developer API keys and resource limits. Billing and administration do not split along with the workspaces. They remain centralized for the organization as a whole.